The lead-finder skill in Anthropic's Small Business plugin tells Claude to confirm that each company still exists and still looks active before it goes on a prospect list. Directories go stale, so taking an association roster at face value puts dead companies in front of the owner. The skill says three bounced calls in a row lead the owner to abandon the list, regardless of how good rows 4 through 47 are. It describes the check as quick and says it protects the first ten rows, "the only ones that get a chance to earn trust."